`option.WithRequestTimeout()` in the Anthropic Go SDK sets a per-retry timeout, meaning a limit for each attempt at a Claude API request. It differs from a context timeout, which covers the whole call with all its retries and doesn't start over when the SDK retries. Here each attempt gets 20 seconds and the call as a whole gets 5 minutes:

```go
ctx, cancel := context.WithTimeout(context.Background(), 5*time.Minute)
defer cancel()

message, err := client.Messages.New(
	ctx,
	anthropic.MessageNewParams{
		MaxTokens: 1024,
		Messages: []anthropic.MessageParam{
			anthropic.NewUserMessage(anthropic.NewTextBlock("What is a quaternion?")),
		},
		Model: anthropic.ModelClaudeOpus5_6,
	},
	option.WithRequestTimeout(20*time.Second),
)
```